"Summarize the key points" is a short user message, while the shared prompt that accompanies it can be large. For a cURL call to `claude-opus-5-6` on the Claude Messages API, the large part goes into a text block within an array, and that block carries the prompt caching marker as one of its own keys. The array is `system`, and the marker is `cache_control`:

```json
{"model": "claude-opus-5-6", "max_tokens": 16000, "system": [{"type": "text", "text": "<large shared prompt...>", "cache_control": {"type": "ephemeral"}}], "messages": [{"role": "user", "content": "Summarize the key points"}]}
```